# Exercise set: predict the feed entry

For each action in a Claude Enterprise organization, name what the Compliance API Activity Feed records. The feed is where writes through the Plugins API are logged, each attributed to the calling key as an `api_actor` with its `apikey_` ID.

## Actions

1. A pipeline uploads a new version to a plugin that already exists.
2. A script changes which version members are served.
3. The script sends a write that sets a value to what it already is.
4. An administrator changes the default installation setting of a marketplace, and 40 plugins inherit that default.
5. Someone deletes a marketplace in claude.ai along with its 12 plugins.
6. One content scan ends with `status: completed`, and another ends `errored`.

## Answers

1. Storing the version emits `claude_plugin_version_created`, and uploading it to an existing plugin emits `claude_plugin_updated`.
2. The served version has a dedicated event, `claude_plugin_served_version_updated`.
3. Nothing is recorded, because no field or setting changed.
4. The feed shows one `marketplace_updated` event. None of the 40 plugins gets an event of its own, although the organization-wide value changes for all of them. The same event name also appears when an administrator or owner starts a synchronization in claude.ai.
5. The feed shows one `marketplace_deleted` event and no per-plugin events. `claude_plugin_deleted` is reserved for a plugin deleted on its own, whether through the Plugins API or in claude.ai.
6. The completed scan emits `claude_plugin_security_scan_completed`, regardless of its `assessment`. The `errored` scan emits no event.